**Q: If I mask a token in Claude Code's sandbox, which servers can receive the real value? I'd like it to go to one host only.**

Use `injectHosts` on the `mask` entry in `sandbox.credentials.envVars`. It is an array of the hosts on which the sandbox proxy may substitute the real value. Leave it out and, for most variables, the proxy can substitute the real value on requests to any allowed host.

```json
{ "name": "GITHUB_TOKEN", "mode": "mask", "injectHosts": ["api.github.com"] }
```

Three details affect how you write the list. Every host in it must also be allowed by `sandbox.network.allowedDomains`. Ports are ignored during matching, so the list can't tell two ports on one host apart. An IPv6 destination goes in as the bare compressed address with no brackets, for example `"::1"`.